# A schedule for the last days on 0.16.0: self-hosted Claude Managed Agents on Kubernetes

Some upgrade work has to happen while the old release is still serving. This sample schedule is for a Kubernetes deployment of self-hosted Claude Managed Agents going from 0.16.0 to 0.20.0, with a maintenance window on Friday.

**Monday: turn off retention.** Releases 0.17.0 and earlier can delete files that a session still needs when `dispatcher.retentionDays` is more than `0`. Set it to `0` and apply the change to the old release, through Argo CD or a similar tool if the team uses one.

```yaml
dispatcher:
  retentionDays: 0
```

If any agent has been paused, the value stays at `0` until that agent's sessions have run again.

**Tuesday: rescue workspaces.** An upgrade from 0.16.0 or earlier can permanently delete the `/workspace` volumes of sessions that were deleted or lost in a restore. Copy the needed files now, while 0.16.0 is running.

**Wednesday: wind down outcomes.** Stop opening new ones and let the open ones finish, because unfinished outcomes get no verdict after the upgrade. Releases after 0.16.0 removed the feature, and `user.define_outcome` returns a `400` error. Switch clients to sending the task in a `user.message`.

**Thursday: keep rollback safe for MCP.** For agents that use MCP servers, set `mcp.max_result_bytes` to `102400` for the new release. That value preserves the old 100 KiB limit on a stored result, which matters because a larger result can end its session permanently after a rollback.

**Later.** Remove `mcp.max_result_bytes` once the team is sure that it will keep 0.20.0 and the servers have enough memory for results of up to 8 MiB.